The example usage for `anthropic_federation_issuer`, a resource of the Anthropic Terraform provider, registers GitHub Actions as a trusted external OIDC identity provider. It labels the resource `example_federation_issuer` and sets just the two required arguments: `issuer_url` points at `https://token.actions.githubusercontent.com`, and `name` is the slug `github-actions`. All optional arguments are left out.

```terraform
resource "anthropic_federation_issuer" "example_federation_issuer" {
  issuer_url = "https://token.actions.githubusercontent.com"
  name       = "github-actions"
}
```